A vendor of call-center software deploys on whichever cloud each customer already uses. Its developer built cheaper refusal retries against the Claude API and now asks whether the feature exists on the other clouds.

That feature is fallback credit, where a refusal's token reduces the cost of retrying on another model. It is offered in beta on all of these platforms:

- Claude API
- Amazon Bedrock
- Amazon Bedrock (bedrock-runtime)
- Claude Platform on AWS
- Claude Models on Google Cloud (Anthropic managed)
- Claude Models on Google Cloud (Google managed)
- Microsoft Foundry

It works only through the Messages API. Send the `fallback-credit-2026-07-01` beta on the first request and the retry, and pass the token from `stop_details` as `fallback_credit_token`. One platform difference matters: Amazon Bedrock and the Google managed offering have no workspaces, so there the token is tied to your caller identity.